A staff engineer is drafting the announcement for an internal set of Claude Code plugins. His first draft said only "install our plugins", and the pilot group replied with access errors and questions about what to type.

As owner of the plugin marketplace, the catalog people install from, he has three duties in a company-wide rollout. He keeps the catalog in a repository that only the company can read. He sends the add command for the host, such as `/plugin marketplace add https://gitlab.example.com/team/plugins.git` for a GitLab repository. And he says what each person needs on their machine.

That last part fixes the access errors. Each person needs read access to the private git repository, with credentials already stored on their machine, because Claude Code runs `git` with interactive prompts turned off.